Finding restaurant and retail leads on the web means checking health inspection databases, delivery platform listings, and mall and district directories. Professional services firms turn up in bar and CPA association directories and on industry award lists, while healthcare organizations appear in state provider directories, practice association lists, and facility licensing records. These pairings of industry and research location come from the industry table in lead-finder, a skill in the Small Business plugin that Anthropic publishes.